Both extremes of AI draft usage are wrong, according to Seth Hain, Epic's SVP of R&D: always using the drafts unedited, and never using any of them. He told Anthropic that this is why an organization has to be able to monitor such use. The feature in question was Epic's capability for drafting quick replies from physicians and nurses to messages from patients.